**`claude-science uninstall --purge` by version**

`claude-science uninstall --purge` deletes different folders on Windows depending on the version of the closed Claude Science desktop app. Check first:

```bash
claude-science --version
```

Version 0.1.73 and later list what they delete and ask you to type `yes`. They delete `%USERPROFILE%\.claude-science`, including your sign-in, environments and projects from before another data location was set, and keep a data location outside that folder. Version 0.1.72 and earlier don't ask. They delete the folder shown under **Settings > Storage > Data location**, and `%USERPROFILE%\.claude-science` stays if that is a different folder. The deletion is permanent.